**`x-api-key` and `anthropic-workspace-id` in raw HTTP to Anthropic-managed Google Cloud**

`x-api-key` and `anthropic-workspace-id` are two headers that must be absent from raw HTTP requests to Claude Models on Google Cloud (Anthropic managed). The workspace header is unnecessary because the workspace ID already forms part of the URL. In place of an API key, the request authenticates with a Google access token sent as a bearer token:

```
Authorization: Bearer <Google access token>
```

The URL for such requests is taken from the platform's documentation page.